An internal developer-tools group passes every shell command and file edit from its coding agent through an additional review call. The group is budgeting a move to cheaper helper agents and has penciled in a 32% saving.

That figure comes from Anthropic's subagent coding benchmark on Claude Managed Agents: Claude Opus 5.5 orchestrating Claude Haiku 5.5 subagents with a delegation system prompt, against Claude Opus 5.5 alone, all at `medium` effort. Every agent there used two custom tools, a shell and a file editor, and their calls went through an extra check as part of the evaluation's safety setup. The reported costs leave that check out.

With it counted, the saving is 27% (interval 25% to 30%) instead of 32%. Since the group also reviews tool calls, it should include its own review cost when comparing the two configurations.